`send(user_message)` is the working method of `ConversationManager`, a class you write to hold a Claude chat history with the Anthropic Python SDK. It appends the user turn to `self.messages`, then calls `client.messages.create` with the model, the system prompt, the full history and a `max_tokens` that defaults to 16000. The reply text is stored as an `assistant` message and returned as a string.

```python
def send(self, user_message: str, **kwargs) -> str:
    self.messages.append({"role": "user", "content": user_message})
    response = self.client.messages.create(
        model=self.model,
        max_tokens=kwargs.get("max_tokens", 16000),
        system=self.system,
        messages=self.messages,
        **kwargs
    )
    assistant_message = next(
        (b.text for b in response.content if b.type == "text"), ""
    )
    self.messages.append({"role": "assistant", "content": assistant_message})
    return assistant_message
```